**My loop appends to `messages` inside the `for` over tool calls, so two calls produce two user turns. Harmless?**

It isn't harmless: on the Claude Messages API, that layout reduces parallel tool use, meaning several tool calls in one response. With `tool_use_1`, `tool_result_1` and so on as shorthand for full blocks, your loop builds this:

```json
// Wrong
[
  {"role": "assistant", "content": [tool_use_1, tool_use_2]},
  {"role": "user", "content": [tool_result_1]},
  {"role": "user", "content": [tool_result_2]}
]
```

The pattern that maintains parallel tool use has one user message:

```json
// Correct
[
  {"role": "assistant", "content": [tool_use_1, tool_use_2]},
  {"role": "user", "content": [tool_result_1, tool_result_2]}
]
```

Collect the results in a list during the loop, then append one user message after it ends. Each result points to its call through `tool_use_id`.